**The `source` argument of `anthropic_skills`**

`source` is an optional String argument on the `anthropic_skills` data source of the Anthropic Terraform provider (`anthropics/anthropic`, public beta). It filters skills by where they come from: when it is provided, only skills from the specified source are returned. The value `"custom"` returns only user-created skills, while `"anthropic"` returns only Anthropic-created skills. This block limits the `items` list to skills that users created.

```hcl
data "anthropic_skills" "mine" {
  source = "custom"
}
```